**We route traffic across Haiku, Sonnet and Opus, and may try Fable or Mythos. Which of these accept keep-tail compaction?**

All five families have supported models. Keep-tail compaction (beta, header `compact-2026-09-04`) summarizes older turns and keeps recent ones verbatim, and it supports these model IDs:

- Haiku: `claude-haiku-5-5`
- Sonnet: `claude-sonnet-4-6`, `claude-sonnet-5`, `claude-sonnet-5-5`, `claude-sonnet-5-6`
- Opus: `claude-opus-4-6`, `claude-opus-4-7`, `claude-opus-4-8`, `claude-opus-5`, `claude-opus-5-5`, `claude-opus-5-6`
- Mythos: `claude-mythos-preview`, `claude-mythos-5`, `claude-mythos-5-1`, `claude-mythos-5-2`
- Fable: `claude-fable-5`, `claude-fable-5-1`, `claude-fable-5-2`

That makes eighteen models, all of them available for this feature on the Claude API. Other platforms can cover a narrower set: Amazon Bedrock, for example, does not list Claude Sonnet 4.6 or Claude Opus 4.6, while Amazon Bedrock (bedrock-runtime) lists both.